**One argument on an `anthropic_beta_*` resource needs its own beta header. Where does that go in Terraform?**

List it in the resource type's `betas` argument, provided the type has one. The Anthropic Terraform provider treats two kinds of beta header differently. Every `beta_` type, such as `anthropic_beta_agent` for Claude Managed Agents, calls a beta API, and the provider sends any header that all calls to that API require without configuration from you. An extra header, such as one that only a single argument needs, is yours to add through `betas`.

Not every type is guaranteed to offer `betas`. The type's reference page on the Terraform Registry lists its arguments and attributes, so check there.